An environment listed by the Anthropic Terraform provider carries its identity (`id`, `name`), user-provided details (`description`, `metadata`), its visibility (`scope`), its configuration (`config`) and three timestamps (`created_at`, `updated_at`, `archived_at`). All nine can only be read. Together they make up one element of the `items` list in the `anthropic_beta_environments` data source.